Gretchen's shell profile has a line, added months ago, that she relied on for quicker responses from Opus 4.6 in Claude Code. In early June 2026 it stopped having any effect.

The line set `CLAUDE_CODE_OPUS_4_6_FAST_MODE_OVERRIDE`. Claude Code 2.1.154, released May 28, 2026, deprecated that environment variable and announced its removal for 06/01. Version 2.1.160 (June 2, 2026) removed it, which made the variable a no-op.

The replacement given in 2.1.154 for fast mode on Opus 4.6 was a pair of commands typed in a session, in this order:

```
/model claude-opus-4-6[1m]
/fast on
```

The first switched the model to `claude-opus-4-6[1m]`, and the second turned fast mode on. Gretchen could delete the old line from her profile, since it did nothing from 2.1.160 onward.